**Keeping region names and tenant IDs readable to intermediaries**

Load balancers and proxies mainly need simple values such as region names and tenant IDs, which are plain ASCII. The authors of SEP-2243 (Model Context Protocol proposal for Streamable HTTP headers, created 2026-02-04) wanted these values left legible and wanted one header name for each tool parameter. They accepted that any component reading an `Mcp-Param-{Name}` header has to look for a prefix. They also accepted a theoretical clash with a literal value, because `=?base64?...?=` is an unlikely thing for a parameter to contain in practice. The option with this trade-off is sentinel wrapping, which Base64-encodes only unsafe values.